**A 500K auto-compact window for Sonnet 5.5 and Haiku 5.5**

Auto-compact moved from a 1M window to a 500K window for Sonnet 5.5 and Haiku 5.5 on December 17, 2026, with Claude Code 2.1.352. The change covered the Claude tab of Claude Desktop when it runs on third-party providers. An admin who wants a different value can set `autoCompactWindow`.